# Five mistaken beliefs about inline tool definitions

The Claude API beta `inline-tools-2026-09-15` lets an application define a tool inside an appended `role: "system"` message, using a `tool_addition` block, while the `tools` array stays fixed. The following assumptions about it are wrong.

**"I also need `mid-conversation-tool-changes-2026-07-01` to show a tool by reference."** The `inline-tools-2026-09-15` header handles changes by reference as well as by value, so the second header is unnecessary.

**"The newer header relaxes where a tool change may go."** Placement is governed by the same rules under both betas. One of them forbids a tool change directly after a paused assistant turn.

**"My retry code has to strip duplicate definitions."** Resending is safe. A `tool_addition` whose definition matches the current tool of the same name has no effect. Only a differing definition replaces the tool.

**"With this beta, deferring every tool is free."** A request in which all tools carry `defer_loading: true` is a 400 unless two conditions both hold: the request sends the `inline-tools-2026-09-15` header, and `messages` contains a `tool_addition` block. When they do hold, the first tool defined by value still costs one full cache miss. Keeping one or more non-deferred tools in `tools` sidesteps both problems, and a tool search tool qualifies.

**"For MCP connector servers I should send both MCP headers."** `mcp-client-2026-09-15` includes `mcp-client-2025-11-20` and is sent in place of it. Check the platform first: the newer beta is offered on the Claude API and on Claude Models on Google Cloud (Anthropic managed).